Rhea maintains a billing service written in Java and has started using Claude Code in her terminal. She wants it to have proper tooling for understanding and restructuring her Java code, and she wonders whether Anthropic ships anything for that language.

Anthropic does: the jdtls-lsp plugin. It sits in the `plugins` folder of the claude-plugins-official GitHub repository, the folder that holds internal plugins developed and maintained by Anthropic. The plugin provides a Java language server for Claude Code. A language server is a program that analyses code in one language and offers its findings to other tools. The server here is Eclipse JDT.LS, and it gives Claude Code code intelligence and refactoring for Java.

To use it, Rhea needs a Java 17 or later JDK and an installation of the `jdtls` server. The plugin covers `.java` files.